A coding auditor preparing the new quarter's review asks which CMS coding edits the screening relies on, and why last quarter's download link for one of them may not work anymore.

The fraud-detection skill in anthropics/healthcare uses two sets of CMS NCCI edits. Medically Unlikely Edits, in the tables `mue` and `mue_medicaid`, feed detectors D1 and D11. Procedure-to-Procedure (PTP) edits, in `ptp` and `ptp_medicaid`, feed detector D2. Both arrive as quarterly CMS zip files.

The PTP download is the fragile one. It is split into four files, f1 to f4, and its name carries a version number:

```
cms.gov/files/zip/medicare-ncci-{q}-practitioner-ptp-edits-ccipra-v###r0-f{1-4}.zip
```

The `v###` part must be re-probed each quarter, so the auditor's team has to look up the current version instead of reusing the previous one.